**Why an agent run can spend more tokens than it was given**

An agent loop on Claude Sonnet 5.6 that ends somewhat above its token target hasn't necessarily hit a bug. When the model is partway through an action and breaking off would cause more disruption than finishing, it may now and then carry on past the figure. This follows from the design of task budgets, the beta Messages API feature set through `output_config.task_budget` on supported models with the `task-budgets-2026-03-13` header: the number guides pacing and is not enforced.